Priya runs IT for a logistics company whose staff use Claude Desktop. People keep adding plugin catalogs they found online, and she wants only approved ones.

The JSON settings `strictKnownMarketplaces` and `blockedMarketplaces` handle this. In the Enterprise Admin Console, she opens **Organization settings > Products > Claude Code**, adds them to the JSON object, and clicks **Save changes**. In Claude Desktop 20.24353.0 or later, when a user adds a plugin marketplace in the app, Claude Desktop refuses one that these lists don't allow.

The lists don't remove what is already there. A marketplace that a user added earlier stays, and its plugins keep working in the Claude tab, although Code sessions on that computer don't load them. In the Code tab, a computer's own managed settings can replace these lists.